# Reference card: naming a version of a custom Agent Skill

Custom Agent Skills are folders of instructions, scripts and resources uploaded through the Claude API's Skills API, and each upload creates a version. This card covers the current API, meaning requests sent without the `skills-2025-10-02` beta header.

| Need | What to use |
| --- | --- |
| Address a version in a URL | Its version ID, `skver_...` (the beta used an epoch-microsecond string) |
| Reuse an ID saved during the beta | `skill_version_`-prefixed IDs are accepted as input |
| Resolve the newest version | `GET /v1/skills/{skill_id}/versions/latest`, a single call |
| Read the newest-version pointer on a Skill | `latest_version_id`, which replaces the beta's `latest_version` (for example `"1759178010641129"`) |
| Show a label to people | `display_name`: up to 255 characters, not unique, derived from the `SKILL.md` `name` when omitted (the beta's `display_title` was unique per workspace and capped at 64) |

**In a Messages request.** The `container` parameter selects the version that runs. A pinned entry in Python looks like this:

```python
container = {
    "skills": [
        {
            "type": "custom",
            "skill_id": "skill_01AbCdEfGhIjKlMnOpQrStUv",
            "version": "skver_01AbCdEfGhIjKlMnOpQrStUv",
        }
    ]
}
```

Take the ID from the create-version response or from the List Skill Versions API. It is a string in every case, so keep the quotation marks in JSON or YAML even when the value looks like a number.

**Warning.** Leaving `version` out does not freeze anything. It has the same effect as `"latest"`: the newest version runs, and anyone in the workspace who uploads a version changes production at once. Development benefits from that automatic pickup, while production should name an exact version.